Developers are helped to make good judgment calls when a handoff gives the reason behind a design decision, according to Anthropic's design plugin. Its example is a note saying that something collapses on mobile because users primarily use it one-handed. The principle is called "Describe the why", and it comes from the `design-handoff` skill in the anthropics/knowledge-work-plugins repository on GitHub.